**Short one: Compliance API, consent events, parent key. Does recording date affect whether they show?**

No, the date plays no part. The Compliance API Activity Feed, which lists your organization's recorded activity through `GET /v1/compliance/activities`, applies a single test to its two consent types, `user_consent_recorded` and `user_consent_revoked`. An activity of either type is returned when it carries an `organization_id`, the field that names the organization where it occurred. One without an `organization_id` is left out of the response. That test covers old and new records alike, so there is no cutoff before which unscoped consent activities appear. If your counts look low, the organization scoping is the rule to check first.